A person who wants Claude to operate their own computer can allow that in Claude Cowork, the Anthropic product built around shared workspaces and long-running tasks. The Claude Help Center phrases the capability as letting Claude use your computer in Cowork. It also has a separate article on using Claude Cowork safely.